Marcus is a product manager scoping a support inbox that works with whole email conversations instead of single messages. His engineers want to know what actions they can promise on a conversation.

The Zoom Mail API reference in the Zoom plugin's rest-api skill (anthropics/knowledge-work-plugins) answers this under the tag Threads. Six operations are listed beneath `/emails/mailboxes/{email}/threads`: list, get, delete, update (through a `modify` path), trash and untrash.

Their operation IDs are `list_email_threads`, `get_email_thread`, `delete_email_thread`, `update_email_thread`, `trash_email_thread` and `untrash_email_thread`. Listing works on the mailbox, while the other five name one thread by `{threadId}`. Because the reference is an endpoint inventory generated from the official Zoom API Hub `paths` object, Marcus can write his specification against those six actions and have the engineers confirm scopes on each operation's API Hub page.